**Giving a Managed Agents agent its own tool**

A Managed Agents agent decides when to use a custom tool partly from text that it is shown, and in the Anthropic Terraform provider that text is the `description` attribute. The parameters the tool expects are declared as JSON Schema, passed as a String in `input_schema`. Two more attributes, `name` and `permission_policy`, complete the set, and none of the four is marked required. Together they form the `tools.custom` schema of the `anthropic_beta_agent` resource.

```terraform
custom = {
  name         = "check_stock"
  description  = "Reports stock for an item."
  input_schema = "{\"type\": \"object\"}"
}
```